A memory store sync failure on a self-hosted Claude Managed Agents (beta) worker is written to the worker's log and is never reported to the session. A refused write to a read-only memory store surfaces somewhere else: the agent receives it as a tool error. To detect sync problems, monitor the logs of the worker, the process that runs the session on your host, because the session itself will show no sign of them.